**Q: How does a Claude Code mod get model output as it's generated, or ask for JSON back?**

Claude Code 2.1.333 added options for both needs to the `$` APIs that mods call. `$.model.stream` gives a mod a model completion that it reads piece by piece as it is written.

For structured output, `$.model.complete` now takes `schema`, which is for JSON replies. It also takes `thinking`, which is for extended thinking. One more change affects what comes back: results of `$.model.complete` now name the model that answered, so the mod can see which model produced the reply.